**Troubleshooting: `401 Authentication failed` when exchanging an Okta token**

*Symptom.* A workload uses Workload Identity Federation (WIF) to exchange an Okta JWT for an Anthropic access token. The exchange comes back as HTTP `401` with error type `authentication_error` and the message `Authentication failed`.

*What success looks like.* A working exchange returns an `access_token` whose value starts with `sk-ant-oat01-`, plus an `expires_in` field that counts seconds.

*Finding the reason.* The `401` response is opaque and does not say what was wrong. Open the authentication history page in the Claude Console, at `platform.claude.com/keys/workload-identity?tab=history`, and read the deny reason recorded there.

*Check the issuer URL first.* On the Okta side, a mismatched `issuer_url` is the most frequent cause. The federation issuer, the Anthropic resource that registers your identity provider, needs a URL containing the `/oauth2/<auth-server-id>` path:

```json
{
  "name": "okta-prod",
  "issuer_url": "https://acme.okta.com/oauth2/aus1a2b3c4d5e6f7g8h9",
  "jwks": { "type": "discovery" }
}
```

An `issuer_url` of `https://acme.okta.com` lacks that path. The Okta org authorization server cannot be used for WIF; use a custom authorization server, which includes the built-in `default` one.

*Check the audience.* A federation rule, which states which tokens are accepted, can pin an `audience` value in its `match` block. Anthropic then rejects tokens issued for any other audience. Confirm that the rule carries the value configured on the Okta authorization server, `https://api.anthropic.com`.

*Check the token file for CLI sessions.* The `ant` CLI rereads the file named by `ANTHROPIC_IDENTITY_TOKEN_FILE` at every exchange. For a shell that stays open a long time, confirm that a timer writes a new Okta token into that file.